Declaring an admin provider block is only half of the setup for a mixed configuration. Each organization-level item must also be routed to that block, one by one. In the beta `anthropics/anthropic` Terraform provider on the Claude API, that covers organization resources such as `anthropic_workspace_member` or `anthropic_service_account`, and it equally covers organization data sources. Given a second block with `alias = "admin"` whose `profile` names an organization-level profile, the line to add to each of them is `provider = anthropic.admin`.

```hcl
resource "anthropic_workspace_member" "dev" {
  provider = anthropic.admin
  # remaining arguments come from the Terraform Registry
}
```